`modernize-review`, the command in Claude Code's code-modernization plugin that has a person decide business rules, gives the size of the job before asking anything. After it skips rules already decided and applies the chosen scope, its instructions tell Claude to say how many rules will be asked, with a time guide of about a minute per ten rules. If no rule is left to review, Claude is told to say so and give the next command.